Notion is labeled the "Primary Discovery Engine" in the search-strategies reference of Brand Voice, Tribe AI's plugin for Claude Cowork. The reference calls it the most valuable single search endpoint for brand discovery. Its reason is that Notion AI Search federates, meaning it returns results from connected sources as well: Google Drive, SharePoint, OneDrive, Slack, Jira and Teams. A single Notion search therefore covers multiple platforms.